Curious to try something familiar, a sales analyst named Joy asks the demo agent in Anthropic's Agent SDK workshop (anthropics/agent-sdk-workshop) for recent news about Apple. A tool responds "No news found for 'Apple'", and she suspects a broken connection.

Nothing is broken. The workshop's tools are mocks that know only the fictional companies, customers and services in its data files, and no real companies. "No customer data available" has the same cause. These error messages list what is known, so the agent will usually correct itself.

For the guided demo, Joy should ask about one of its three companies: Tinplate Merchant Systems, Bucklefern Commerce Holdings or Ironvane Freight Systems. Each breakout exercise has its own data, and she can see what is available by opening the files matching `data/*.json`.